**Q: We reach Claude via bedrock-runtime on Amazon Bedrock. Can we use strict tools there, and is the feature production-ready?**

Yes, bedrock-runtime is supported, and strict tool use (setting `strict: true` so that tool inputs follow your JSON Schema) has stable status. It is stable on each of these platforms:

- Amazon Bedrock, including bedrock-runtime
- Claude Platform on AWS
- Claude Models on Google Cloud, both Anthropic managed and Google managed
- Microsoft Foundry
- The Claude API

Beyond the platform, confirm that your model is one that supports the feature, for example `claude-opus-5-6`, `claude-sonnet-5-6` or `claude-haiku-5-5`. On any of these platforms, rely on schema conformance only when the stop reason is `tool_use`.